A WAV file, as the Zoom plugin's Windows Meeting SDK "Send Raw Data" guide describes it, has two parts: a RIFF header of 44 bytes, then audio data made of 16-bit signed PCM samples. When the file is played through a virtual microphone (custom audio sent into a Zoom meeting), the header is skipped and only the samples are sent. The guide's example opens the file in binary mode and moves past the header like this:

```cpp
std::ifstream file(audio_source_, std::ios::binary);
// Skip WAV header (44 bytes for standard WAV)
file.seekg(44, std::ios::beg);
```